**Q: Does self-hosted Claude Managed Agents do implicit TLS for outgoing mail, or STARTTLS? I'm asking before I request a relay from our network team.**

Ask for STARTTLS, where the connection is upgraded to TLS instead of using TLS from the first byte. Port `465` doesn't work as `mail.port`: the server logs `mail.port: 465 is a port for TLS from the first byte`, and the fix is to use port `587`.

The relay also has to offer STARTTLS on the port you configure. When it doesn't, the log shows `the server does not offer the upgrade`, and you need a different mail server or a port that offers STARTTLS. Restart the Managed Agents server after either change.